# Decision Guide: Which MCP Server Type Fits the Service?

A Claude Code plugin reaches external services through Model Context Protocol (MCP) servers, and adding one starts with choosing a type. This guide follows the `mcp-integration` skill of the plugin-dev plugin in anthropics/claude-plugins-official, which closes with one line of advice: "Focus on stdio for custom/local servers, SSE for hosted services with OAuth."

**If the server is custom or local,** that advice points to stdio. The skill's `examples/` directory has a working configuration for a local stdio MCP server in `stdio-server.json`.

**If the target is a hosted service or a cloud API,** the skill's quick reference points to SSE (Server-Sent Events), which travels over HTTP and authenticates with OAuth. The matching example is `sse-server.json`, a hosted SSE server with OAuth. A minimal entry looks like this:

```json
{
  "hosted-service": {
    "type": "sse",
    "url": "https://mcp.example.com/sse"
  }
}
```

**If the target is an API backend that takes a token,** choose the HTTP type, whose transport is REST and whose authentication is by tokens. See `http-server.json`, a REST API with token auth. The skill shows the token passed in a header:

```json
{
  "type": "http",
  "url": "https://api.example.com",
  "headers": {
    "Authorization": "Bearer ${API_TOKEN}"
  }
}
```

**If the work is real-time or streaming,** the quick reference assigns it to ws, which uses WebSocket transport and, like the HTTP type, authenticates with tokens. The three example files that the skill lists cover stdio, SSE and HTTP; none of the three is a ws configuration.